**Q: Zoom Video SDK, Windows: what goes in the handler that fires when someone's video turns on or off?**

That handler is `onUserVideoStatusChanged`. The delegate example in the Zoom plugin's Video SDK skill (anthropics/knowledge-work-plugins) walks `userList` with `GetCount()` and `GetItem(i)`, skips the local user returned by `getSessionInfo()->getMyself()`, and reads each remaining user's `GetVideoPipe()->getVideoStatus()`. When `status.isOn` is true it calls `SubscribeToUser(user)`, and otherwise `UnsubscribeFromUser(user)`. Both are methods of `m_videoManager`, the delegate's `VideoCanvasManager` helper.

```cpp
void onUserVideoStatusChanged(IZoomVideoSDKVideoHelper* helper,
                               IVideoSDKVector<IZoomVideoSDKUser*>* userList) override {
    IZoomVideoSDKUser* myself = g_sdk->getSessionInfo()->getMyself();

    for (int i = 0; i < userList->GetCount(); i++) {
        IZoomVideoSDKUser* user = userList->GetItem(i);
        if (user == myself) continue;

        ZoomVideoSDKVideoStatus status = user->GetVideoPipe()->getVideoStatus();
        if (status.isOn) {
            m_videoManager->SubscribeToUser(user);
        } else {
            m_videoManager->UnsubscribeFromUser(user);
        }
    }
}
```